**Which field keeps a tool call open?**

*Messages API, async tools. What does the API look at to tell "still working" from "done"?*

It looks at `status` on the `tool_result` block. A block with `status: "running"` is a running result, and the call stays open after it. Every other `tool_result` block is a final result and closes the call.

```json
{ "type": "tool_result", "tool_use_id": "toolu_01", "content": "Started job 12. The tests are still running.", "status": "running" }
```

Remove `status` from that block and the same text ends the call. The API takes a call's state only from the conversation in `messages`. This works on Claude Opus 4.8 and newer models without a beta header, for custom tools that the request defines, and older models return a 400 error.